Halfway through an eval run for a translation service, a teammate switched the model setting. Some rows of that round came from one model and the rest from another, and the developer wants readers of the results to see this at a glance.

Claude's hillclimb eval report has a field for it. In the hillclimb/v2 `state.json`, each `Variant` is one version under test, and its optional `model` field lists the distinct `row.model` values found among that variant's rows. The type allows a single name or several:

```ts
model?: string | string[],
```

When more than one value is listed, the renderer that produces `report.html` shows a "mixed" chip. For the interrupted round, the field holds an array of both model names, and the chip tells readers that the scores come from more than one model.